**Review my plan: wrap every Python call to fix the header?**

*Since `anthropic` 2.0.0 my proxy doesn't get `X-Api-Key`. I was going to patch each call site. There are dozens. Is there a central place?*

Yes, the HTTP client. The Anthropic Python SDK 2.0.0 sends the key as `Authorization: Bearer`, and an `auth` function can move it back. The function runs on every request the client sends, retries included:

```python
import httpx2
from anthropic import Anthropic, DefaultHttpxClient


def send_x_api_key(request: httpx2.Request) -> httpx2.Request:
    if request.headers.get("Authorization") == f"Bearer {api_key}":
        del request.headers["Authorization"]
        request.headers["X-Api-Key"] = api_key
    return request


client = Anthropic(api_key=api_key, http_client=DefaultHttpxClient(auth=send_x_api_key))
```

The import is `httpx2`, and the function must return the request. For `AsyncAnthropic`, reuse it with `http_client=DefaultAsyncHttpxClient(auth=send_x_api_key)`.